**Q: Under what circumstances will a Claude Managed Agents tool call stop and wait for my Ruby app, and how do I get it moving again?**

A: A call pauses, showing `evaluated_permission` of `:ask`, in two situations. Either the permission policy is `always_ask`, or the policy is `auto` and no determination was reached for that call. So `auto` doesn't rule out pauses, and your loop needs a handler under both policies.

Answer with a `user.tool_confirmation` event. Its `tool_use_id` is the paused event's `id`, and its `result` is `"allow"` or `"deny"`:

```ruby
if event.evaluated_permission == :ask
  client.beta.sessions.events.send_(
    session.id,
    events: [{
      type: "user.tool_confirmation",
      tool_use_id: event.id,
      result: "deny"
    }]
  )
end
```

This example sends `"deny"`, the right answer when nobody is watching the run. Never send `"allow"` to every paused call.